Quotes at a landscaping company are drafted by an agent that hands tricky drainage and grading questions to a second model for guidance. The pairing had Claude Opus 4.8 giving the guidance. After the main model was changed to Claude Sonnet 5.5, the setup was rejected.

The feature involved is the advisor tool, in which the model doing the work, the executor, consults another model as its advisor. With Claude Sonnet 5.5, the advisor tool rejects three advisors: Claude Opus 4.8, Claude Opus 4.7 and Claude Sonnet 5. This is one of the five breaking changes in Sonnet 5.5 for code written for Claude Sonnet 5.

Sonnet 5.5 is the previous Sonnet and is still served, so the company can keep it as the executor. The developer has to change the advisor to a model outside those three; swapping Opus 4.8 for Opus 4.7 or Sonnet 5 fails the same way.